**Confirming that a triage run stayed in scope**

Confirming that nothing was modified, meaning no issue state, no code and no pull request, is one part of checking a run of Anthropic's Sentry triage quickstart. A reviewer also confirms that the agent searched only the chosen org and project and ordered the top issues by the number of users affected. The report must say plainly whether Seer, the root-cause analysis option, was available, and mark every top issue **Seer RCA** or **Model hypothesis**. These checks form the verification step of the checklist in the quickstart's skill.md.